**Keeping self-hosted server credentials away from Anthropic's API**

Your token or server API key reaches Anthropic if you run a request against `https://api.anthropic.com` while holding credentials for a self-hosted Claude Managed Agents server. The risk arises when you reuse example requests, for instance while preparing to unpause an agent. Check the host in each one before sending it, and make sure that it begins with `$ANTHROPIC_BASE_URL`, which points at your own server.